**Is there any way to skip Anthropic's review if nobody outside our Claude Console organization will ever use the login?**

Yes. A Sign in with Claude OAuth app (a beta feature) that is limited to members of your Claude Console organization goes live without a review. Open the app's **Settings** tab, select your organization under **Who can link**, and save. The status changes to **Active**, and people outside the organization can't sign in.

If a later change to the app goes under review, members can keep signing in while it's pending. Be careful about widening the audience, though: opening the app to other people later can stop members from signing in until Anthropic approves it.